# Questions and answers: wiring an AKS pod to a managed identity for Claude API access

Entra Workload Identity lets a pod on Azure Kubernetes Service (AKS) act as a user-assigned managed identity, get a Microsoft Entra token, and exchange it for an Anthropic access token.

**What makes the Azure environment variables appear in the pod?**
The `azure-workload-identity` mutating webhook injects them. The ServiceAccount needs the annotation `azure.workload.identity/client-id: <IDENTITY_CLIENT_ID>`. The pod needs the label `azure.workload.identity/use: "true"` and a `serviceAccountName` naming that account. The pod then receives `AZURE_FEDERATED_TOKEN_FILE`, `AZURE_CLIENT_ID` and `AZURE_TENANT_ID`.

**Which managed identity ID goes where?**
After `az identity create`, read both with `az identity show`. The `clientId` value goes in the annotation. The `principalId` value, the Object ID, becomes the token's `oid` claim, which the Anthropic federation rule (the claims Anthropic requires) matches.

**Why does Entra trust a token signed by my cluster?**
A federated credential on the managed identity trusts the cluster's OIDC issuer, whose URL is stored in `AKS_OIDC_ISSUER`, for one specific service account:

```bash
az identity federated-credential create \
  --resource-group <RESOURCE_GROUP> \
  --identity-name claude-inference-identity \
  --name claude-inference-aks \
  --issuer "$AKS_OIDC_ISSUER" \
  --subject system:serviceaccount:inference:claude-inference \
  --audience api://AzureADTokenExchange
```

The subject has the form `system:serviceaccount:<namespace>:<service-account>`.

**Should `--audience` be my Claude API app registration?**
No. Entra fixes that value at `api://AzureADTokenExchange` for Kubernetes service account tokens that it receives. The Claude API registration's client ID appears elsewhere, as `aud` in the v2.0 Entra token and as `audience` in the federation rule.

**Do I pass the projected token file to the Anthropic SDK?**
Not on the Entra route. Redeem it first at `https://login.microsoftonline.com/<TENANT_ID>/oauth2/v2.0/token` with a federated `client_credentials` grant, and give the SDK the Entra token that comes back.